Employees, locations or a revenue band can each express how large a prospect company is, and that figure fills the "Size" column. Where the company is, stated as its city plus its distance from the business owner, fills "Location". The person to approach appears under "Contact" by name and title, with "unknown" as the alternative entry. All three conventions belong to the XLSX prospect list of lead-finder, a skill in Anthropic's Small Business plugin.